A cron job at a font foundry checks for new agent jobs every minute and starts a container by hand-rolled logic. The developer would rather own only the launch step.

Claude Managed Agents (beta, on the Claude API and Claude Platform on AWS) supports this with a spawn script, one way to give each session its own self-hosted sandbox. A poller on the host claims work and calls your script once for each work item. Setup has three steps:

1. Build a sandbox image that installs the `ant` CLI and uses `ant beta:worker run` as its entrypoint.
2. Write a script, here `spawn.sh`, that forwards the session details into a fresh sandbox.
3. Start the poller on the host:

```bash
ant beta:worker poll --on-work ./spawn.sh
```

The script can launch its sandbox on any platform, so the foundry keeps its existing container tooling.